# Troubleshooting: Claude Sends 2 Instead of 14 to an MCP Tool

**Symptom.** A staff member asks Claude for a meeting room at 2 p.m. and ends up with a booking at two in the morning. No error message appeared at any point.

**Cause.** The tool `find_available_rooms`, written with the MCP Python SDK, declares its input as `hour: int` and reads it on a 24-hour clock. That type hint says only that the value is a whole number. It does not say whether hours run from 1 to 12 or from 0 to 23, so for 2 p.m. Claude has to guess between 2 and 14. The tool accepts 2 as two in the morning, which is why the mistake is silent.

**A fix that fails.** Describing the input as "The hour." repeats its name and leaves both 2 and 14 possible.

**A fix that works.** State the range and give an example. Wrap the type in `Annotated` and add a `Field` from the Pydantic library:

```python
from typing import Annotated
from pydantic import Field

@mcp.tool()
async def find_available_rooms(
    day: date,
    hour: Annotated[
        int, Field(description="Start hour on a 24-hour clock (2 p.m. is 14).")
    ],
    people: int = 1,
) -> dict[str, Any]:
    ...
```

The type is still `int`, and the tool definition that Claude reads now shows the text beside it, leaving one possible choice:

```json
"hour": {
  "description": "Start hour on a 24-hour clock (2 p.m. is 14).",
  "type": "integer"
}
```

**Adding limits.** The same `Field` can carry a minimum (`ge`) and a maximum (`le`), as in `Field(ge=0, le=23, description="...")`. Claude sees those limits in the definition, and the SDK rejects values outside them. A value of 2 lies within 0 to 23, so the description is what resolves this particular mix-up.